Two tenants, or a trusted and an untrusted body of code, should not share a database, a server API key or workers in self-hosted Claude Managed Agents. The rule also covers workers that reach systems restricted to certain callers, because such a workload sits at a different trust level. What keeps these cases apart is a separate deployment: one for each tenant and one for each trust level, with none of those three components in common.